Priya maintains a mid-sized web service and uses Claude Code for refactoring. Her complaint is that Claude renames a function, reports that it is done, and then her build fails on an import that no longer resolves. She also notices Claude searching for the word `process` and wading through comments and unrelated matches.

A code intelligence plugin for Claude Code addresses both problems. It gives Claude the live diagnostics and go-to-definition that Priya's editor already has. With it, Claude catches type errors and missing imports introduced by its own edits before she runs the build, and it finds definitions and references by symbol instead of by text search.

Priya installs her language's language server binary, then the matching plugin from Anthropic's official marketplace. The plugin works in terminal sessions; cloud sessions don't start plugin language servers.